Which failed checks deserve a second try, and which need a human? An engineer at a bike-share operator asks this after a plugin author spent an hour hunting for a defect that vanished on a rerun.

Marketplace validation in the Claude Enterprise Plugins API (`validate_repository` and `validate_archive`) returns a report whose findings carry codes. Eight codes signal transient conditions, where an identical request might succeed later. The engineer keeps them in a Python set:

```python
TRANSIENT = {
    "marketplace_host_rate_limited",
    "marketplace_host_server_error",
    "marketplace_host_timeout",
    "marketplace_host_unreachable",
    "marketplace_repo_access_denied",
    "marketplace_sync_transient_fetch_budget_exhausted",
    "marketplace_validate_network_error",
    "marketplace_validate_deadline_exceeded",  # usually transient
}
```

A report with one of these codes goes to a retry queue before anyone is paged. `marketplace_validate_deadline_exceeded`, reported when validation does not finish within 120 seconds, is only usually transient, so retries should be capped. They also count toward the limit of 10 validations a minute per organization.